Funnel's plugin for Claude has four measurement tools that concern accounts, performance and saturation, as named in its claude.com marketplace listing:

- `measurement_list_accounts_and_partitions`
- `measurement_get_performance_report`
- `measurement_list_performance_channels_and_sources`
- `measurement_get_source_saturation_curve`

Two of the four names refer to performance, one to accounts and partitions, and one to a saturation curve. They belong to the 13 Funnel tools that share the `measurement_` prefix.